Priya maintains a logistics web app whose team works inside containers, and she wants Anthropic's command-line coding tool to be available as soon as a teammate opens the environment. Anthropic publishes a Dev Container Feature for this purpose. A Dev Container Feature is a component that a project lists in its `devcontainer.json` file. This one is named Claude Code CLI, has the id `claude-code`, and lives in the GitHub repository anthropics/devcontainer-features under `src/claude-code`. Its README describes its job in one line: "Installs the Claude Code CLI globally". Priya can therefore let the feature perform that global install in the dev container by listing it:

```json
"features": {
    "ghcr.io/anthropics/devcontainer-features/claude-code:1": {}
}
```

The feature requires Node.js and npm to be available in the container.